Residents of an apartment building can ask a bot about the house rules. In the first version, the developer glues the entire rulebook and the resident's question into one long user string, so the fixed text and the changing text are mixed together on every call.

Anthropic's cURL example for Claude prompt caching keeps the two apart. The large shared prompt goes in `system`, written as an array with a single text block that carries `cache_control`. The user turn in `messages` has no `cache_control` at all:

```json
{
  "model": "claude-opus-5-6",
  "max_tokens": 16000,
  "system": [
    {"type": "text", "text": "<large shared prompt...>", "cache_control": {"type": "ephemeral"}}
  ],
  "messages": [{"role": "user", "content": "Summarize the key points"}]
}
```

This follows the placement rule that the marker belongs on the last block of the stable prefix. For the building bot, the rulebook replaces the placeholder and each resident's question becomes the unmarked user turn.